**Q: Checking my understanding of Zoom Cobrowse: the customer's session should be running before the agent tries to connect?**

Correct. The Cobrowse preflight runbook in the partner-built Zoom plugin (anthropics/knowledge-work-plugins repository) recommends this sequence:

1. The customer gets a customer JWT and starts the session.
2. The PIN is generated on the customer side and arrives through the customer SDK's `pincode_updated` event.
3. The agent gets an agent JWT and joins with that PIN.

The JWT is the token that your backend signs for each role. According to the runbook, starting the agent flow before the customer session is active often causes join failures, and wrong session order is one of two causes it gives for an agent who cannot find the PIN.